Ana's research group names each release of its dataset search server after the day it ships. She wants to keep that habit when listing the server in the MCP Registry, the preview-stage registry for Model Context Protocol (MCP) servers. Date-style strings in `server.json` are accepted, but they fall into two classes. Semantic dates, which are valid semantic versions, are recommended: `2025.11.25` and `2025.6.18` are examples. Non-semantic dates, such as `2025.06.18` and `2025-06-18`, are merely allowed. Both `2025.6.18` and `2025.06.18` carry a caution. They differ by a single zero, yet only the first is semantic, and the registry always marks a version it cannot parse semantically as "latest". Ana should write June 18 as `2025.6.18`.